`AWS_REGION` sets the AWS region for a Claude Platform on AWS client, such as `AnthropicAWS` in Python. The region is required and can also be given as a constructor argument. This differs from `AnthropicBedrock`, the client for the partner-operated Amazon Bedrock service, which falls back to `us-east-1`. The Claude Platform on AWS client has no such fallback, so one of the two ways of setting the region must be used.